**What's off limits for a Skill once it runs on the Claude API?**

*I'm reviewing a teammate's Agent Skill before we upload it for API use. Give me a checklist of things that will break.*

Check the Skill's instructions and scripts against three constraints of the Claude API runtime:

1. **No network access.** A Skill cannot access the internet or make external API calls, so flag any download or outbound request.
2. **No runtime package installation.** New packages cannot be installed during execution, so flag any install step.
3. **Pre-configured dependencies only.** Compare every import with the list of available packages in the code execution tool documentation.

These rules are specific to the Claude API. Claude Code and claude.ai give Skills different environments, so a successful test there proves little.